# Troubleshooting: disk and file problems in the Claude Agent SDK for TypeScript

The Claude Agent SDK for TypeScript runs the Claude Code CLI, which reads configuration files at startup and saves session data to disk. These entries cover four ways that file handling surfaces as a symptom.

**A session's transcript is missing after the run.** A full disk or a disk quota can keep the CLI from saving the session transcript or `~/.claude.json`. Version 0.3.317 added a system message named `session_writes_lost` for this case, sent after the last result, so a host has to keep reading past that result to see it. Version 0.3.319 narrowed the message to runs where the CLI exits 0. When a run ends on an error result, only the stderr line reports the loss.

**`deleteSession()` rejects with `ENOTEMPTY`.** The session's folder could not be fully deleted. Version 0.3.319 introduced this rejection, so treat the cleanup as incomplete.

**Claude Code fails during startup.** Check the startup failure reason. `config_file_invalid` (added in 0.3.318) means that a configuration file read at startup isn't valid JSON. Two other reasons point away from configuration files: `sandbox_required_unavailable` (0.3.314) says that a required sandbox cannot run, and `initialize_not_first` (0.3.317) says that a `--await-initialize` launch received something other than the initialize request as its first stdin line.

**The extracted CLI is not in Claude Code's temp root.** Version 0.3.309 changed `extractFromBunfs()`, the function that extracts the embedded CLI, to use a per-user temp directory of its own: `claude-agent-sdk-<uid>`, or `claude-agent-sdk` on Windows. A file already there is reused only when its bytes match the embedded binary. Any other file is replaced.